**Four operations, three paths, one tag**

Four endpoint operations cover sending a chatbot message, editing one, deleting one, and link unfurls. They occupy only three path templates (URL paths that may contain placeholders), because editing and deleting both use `/im/chat/messages/{message_id}`. All four fall under one grouping tag, "Chatbot Messages". These counts describe the Zoom Chatbot API as inventoried in `chatbot.md`, a rest-api reference file of the Zoom plugin, the partner-built Claude plugin in Anthropic's `knowledge-work-plugins` GitHub repository.